**Q: Got into the Claude Platform research preview for MCP tunnels, and our Messages API app now reaches the internal server. Sales wants the same server in claude.ai. Can they ride on my tunnel?**

They can't. Using one private Model Context Protocol (MCP) server in both Claude Platform and Claude Enterprise takes a separate MCP tunnel for each product. Access is per product too, so your place in the Claude Platform research preview covers only the first half.

Members who work in claude.ai use MCP tunnels through Claude Enterprise. For the sales team, that leaves two steps: ask your Anthropic account team for access to MCP tunnels in Claude Enterprise, then set up a second tunnel for that product to the same server.